**Q: Our quarterly financial analysis has to use the same method every time. My guess is that this is a job for a Claude skill. Am I right?**

You are. Anthropic's article "Extending Claude's capabilities with skills and MCP servers" (December 19, 2025) says skills, which are reusable instructions that teach Claude how to do something, work best for processes where consistency matters. Its examples are quarterly financial analyses that must follow the same methodology every time and compliance reviews with mandatory checkpoints. The same list names multi-step workflows involving tools, such as meeting prep that pulls from multiple sources and then creates structured documents. If the analysis also needs live data, that part is the role of a Model Context Protocol (MCP) server, which gives Claude access to external systems.